**How do I tell whether Claude on Bedrock is done talking or waiting on a tool?**

Read the stop reason. Every response from Claude on Amazon Bedrock includes one, and it states why Claude stopped generating. In Python it sits on the response under the key `stopReason`:

```python
stop_reason = response["stopReason"]
```

A value of `"tool_use"` means that Claude wants to call a tool, while `"end_turn"` means that it finished its response naturally. Application code uses this field as its decision point: on `"tool_use"` it runs the requested tools and returns the results to Claude, and otherwise it leaves tool processing out. Skipping the check and always handling tool results leads to empty messages in the history when Claude answers without a tool.